**Q: Older code I inherited passes `participantId` to Zoom's `drawParticipant`. I believe that's been deprecated. Am I right?**

Yes. In the Zoom Apps SDK Layers API, the `participantId` parameter of `drawParticipant` is deprecated, and `participantUUID` should be used instead. `participantUUID` is a string that serves as the meeting-specific participant identifier. The `drawParticipant` method positions a participant's video feed on the canvas. It takes a `DrawParticipantOptions` object and returns a promise of a `GeneralMessageResponse`, per the Layers API reference in the partner-built Zoom plugin for Claude.

```typescript
drawParticipant(options: DrawParticipantOptions): Promise<GeneralMessageResponse>
```

```javascript
await zoomSdk.drawParticipant({
  participantUUID: 'uuid-from-getMeetingParticipants',
  x: 40, y: 100,
  width: 580, height: 500,
  zIndex: 1,
  cutout: 'person'
});
```